**From nested ternaries to switch statements**

A nested ternary is an inline conditional expression that contains another one. Swapping such expressions for a clearer conditional structure, with switch statements given as the example, is one of the jobs described for an agent in the Claude plugin marketplace on claude.com. The same agent cuts down how deeply code is nested, removes code that is redundant, and gives variables and functions better names. All four refinements are attributed by the listing to Code Simplifier.